**Telling whether removal of External Storage has begun**

Once a delete begins removing Anthropic External Storage, there is no way to reverse it. The storage can no longer be attached, and a further delete completes the job. This can happen on storage in the `draining` state even when the API refused the delete. The Anthropic Terraform provider reports the situation on the `anthropic_beta_external_storage` resource through a read-only boolean that is true from that point: `removal_started`, under `status.draining`.